`status` is the body parameter of the Claude API's Update API Key endpoint (`POST /v1/organizations/api_keys/{api_key_id}`) that sets the status of the API key. It is optional. Three string values are accepted, `"active"`, `"archived"` and `"inactive"`, and null is allowed as well. The following request body sets a key's status to archived:

```json
{"status": "archived"}
```